**Supplying custom variables to Claude Code in GitHub Actions**

A run of Claude Code may need custom environment variables, for instance one marking the target as staging and another turning on debugging. With the Claude Code Base Action, these are written as name and value pairs inside a JSON `"env"` object, such as `{ "env": { "ENVIRONMENT": "staging", "DEBUG": "true" } }`. That JSON is passed to `anthropics/claude-code-base-action` in the input named `settings`.